**The HIPAA configuration for Claude Code (local mode) and Claude Cowork (local mode)**

The HIPAA configuration is an organization setting that brings Claude Code (local mode) and Claude Cowork (local mode) under Anthropic's Business Associate Agreement (BAA). Local mode means a session that runs on a member's own computer. In a HIPAA-ready Claude Enterprise organization, the Primary Owner must apply the configuration to both products. This is an additional step, on top of activating HIPAA compliance and accepting the BAA.